While compiling a timeline of MCP governance for an internal briefing, a technical writer named Oren finds old notes that mention a "Triggers and Events" group. He cannot match that name to any current working group and suspects he copied it wrong.

His notes were right. The body now called the MCP Tasks and Events Working Group received its initial charter on 2026-03-24, and at that point it was named the Triggers and Events WG. The older wording survives in the group's incubation repository, modelcontextprotocol/experimental-ext-triggers-events. For his timeline, Oren can record 2026-03-24 as the date of the first charter under the original name, and list the group under its present title, which it took in a rename on 2026-10-16. Its mission includes defining how servers proactively notify clients of state changes.